More than a quarter changed, or a test file removed, is the threshold at which an uplift's tests are flagged for human review after the legacy and working-copy test files are compared. Weakened assertions escape this comparison, which sees only file changes. Separately, each delta classed Behavioral-silent in `DELTA_CATALOG.md` needs a working-copy test that names the file of its site; one without such a test is listed, with a characterization test at that site as the remedy. Both checks belong to the `modernize-verify` command of Claude Code's code-modernization plugin.